Lena maintains infrastructure for a game studio, and her Claude apps gateway container has to use the credentials of the EC2 instance it runs on. Amazon Bedrock calls fail with 502 and the log line `Could not load credentials from any providers`.

An ECS task role, or IRSA (an IAM role bound to a Kubernetes service account) on EKS, is the preferred way to give the gateway its AWS credentials. Lena can't adopt either yet, so the gateway depends on instance metadata, where IMDSv2's default hop limit of 1 blocks access from inside a container. Raising the limit to 2 lets the container load credentials:

```bash
aws ec2 modify-instance-metadata-options --instance-id <id> --http-put-response-hop-limit 2
```

This change has tradeoffs, which the gateway's platform-agnostic inference errors table covers. It is meant for cases where instance credentials are unavoidable.